# Where Code sessions run in Claude Desktop on Claude for Government

Claude Desktop offers three ways to work with Claude: Chat, Cowork, and Code. Cowork runs shell commands inside a dedicated local virtual machine. Code, the mode for software development, does not. A Code session uses the Claude Code built into the desktop application and runs on the user's workstation itself, so each shell command that Claude runs executes on the workstation's operating system under the user's own account.

On macOS and Linux, an operating-system-level sandbox surrounds those shell commands. The application builds it from two organization settings on the Config page: **Allowed network hosts** and **Allowed workspace folders**. The sandbox exists whenever at least one of the two restricts access, and the default configuration does restrict access.

Writing and reading have different limits inside the sandbox. A command can create or change files in three places: the session's folder, the other folders that **Allowed workspace folders** permits, and temporary locations. Reading is broader. A sandboxed command can read any file on the device that the user's account can open, unless **Block reads outside workspace folders** is on, a setting for Claude Desktop 1.46388.1 or later. By default, a sandboxed command runs without a prompt to the user.

The sandbox is a limit on Claude, and a user who wants to loosen it can do so. In their own Claude Code settings, a user can widen the set of files that sandboxed commands may read or change. A user can also exempt specific commands in a Claude Code settings file. An exempted command runs outside the sandbox, governed by the permission mode that the user selects for the session.